**Using `/status` to verify managed settings in Claude Code**

The `/status` command lets a developer check that managed settings have reached a device. Managed settings carry organization policy and take precedence over local developer configuration. After an administrator configures them, a developer runs the command inside Claude Code in a terminal:

```text
/status
```

On the **Status** tab, the developer looks for `Enterprise managed settings` in the list of setting sources.